Turn 8 of a session in a film-budgeting tool went to an older Claude model with a trimmed tool list, which stayed trimmed afterward, and nothing was reported. Turn 9 returned to Claude Fable 5.1, and there the break appeared. The developer combed through turn 9's code and found nothing new.

The edit happened earlier. Preserved thinking checks that the conversation before a replayed thinking block is unchanged, but an edit made at a downgrade is reported only on the next Claude Fable 5.1 turn. That holds for a re-rendered system prompt, a re-rendered tool list or thinking stripped at the switch.

So when a break shows up on a Claude Fable 5.1 turn, inspect the most recent downgrade. A clean response from the older model doesn't show that the request was edit-free. Fix the switch code so that it leaves prompts, tools and thinking blocks alone.